**Q: I suspect a serverless host with a short request timeout would cut off the CopilotKit finance assistant mid-answer. Is that a real problem?**

Yes, it is. In this Claude Managed Agents quickstart a single agent turn can run for minutes, because the agent runs bash and web searches in its workspace, and the reply streams over SSE (server-sent events). The server caps each turn at 5 minutes.

On serverless platforms, the README says to raise the function's max duration. A platform that buffers responses or caps requests at a few seconds can host the static frontend, but it cannot host the runtime, which is the Node server that streams the replies.